# Decision guide: Claude Desktop settings that depend on the inference provider

Several managed settings that changed in December 2026 matter only for certain providers or sign-in methods. Find the case that matches the deployment.

**The provider is `anthropicGoogleCloud`** (Claude Models on Google Cloud, Anthropic managed) **and users should sign in with Google.** Set `inferenceCredentialKind` to `interactive`. Claude Desktop v19.28495.1 (2026-12-15) made that value, which means Sign in with Google, work with this provider.

**Sign-in uses `inferenceGatewayOidc` or `inferenceIdpOidc`, and some computers lack a working account broker.** Use the option `browserFallback`, which v19.28495.1 added to both settings. It continues the sign-in in the browser when the operating system's account broker is missing or fails.

**The provider is Amazon Bedrock or Vertex AI and the base URL is Amazon's or Google's own host**, such as a VPC endpoint. Review `toolSearchEnabled`. From v19.56994.1 (2026-12-22), leaving it unset turns on tool search and Claude Code's other experimental betas in this case.

**`toolSearchEnabled` is set to `false`.** Version 19.28495.1 gave that value one more effect: it also leaves out the beta value `per-turn-control-2026-07-01`.

**`autoModeEnabled` is `false` and users work in Manual mode.** The provider may still check commands. Version 19.39161.1 (2026-12-17) extended the provider's check of the Claude tab's shell commands in Manual mode to Vertex AI, Foundry, Claude Platform on AWS, Claude Models on Google Cloud (Anthropic managed), and Amazon Bedrock. On Bedrock, Sonnet 4.5, Opus 4.1, and older models were excepted.